**Reading `error.details.error_code` through an SDK**

`error.details.error_code` identifies why the Admin API refused an External Storage request, where an External Storage is Anthropic's record of your bucket in Enterprise Frontier Safeguards (EFS, in beta). The Python, TypeScript, C#, Go, Java, PHP and Ruby SDKs put the whole response body in the error's text, so printing the error reveals the field. The Rust SDK leaves the body out, and Rust code calls `error_code()` on the API error instead. In Python:

```python
import anthropic

client = anthropic.Anthropic()

try:
    client.beta.organization.external_storage.create(
        display_name="Claude retention",
        provider_config={
            "type": "gcp",
            "project_number": "123456789012",
            "bucket_name": "acme-claude-retention",
            "region": "us-east5",
        },
    )
except Exception as error:
    print(error)
```